A librarian who leads technology help sessions for adults got a question from a patron who uses Claude: why would a company rewrite its user agreement at all? He wanted to give Anthropic's own stated reason instead of speculating.

The Claude Help Center article "Terms of Service Updates" supplies one. Introducing the changes to the Consumer Terms of Service that took effect on April 15, 2024, Anthropic stated that it reviews its policies and terms to ensure it is providing the highest level of protection and clarity for its users. The librarian can pass along those two aims, protection and clarity, and attribute them to Anthropic. For a concrete illustration from that update, he can mention that Anthropic reorganized and simplified the Terms of Service, with some help from Claude, to make them easier to understand.